**Removing a question from the dialogue, adding a lookup**

Cutting one exchange out of an agent's conversation does not guarantee a lower bill, since the agent may spend that turn on something else. Claude Sonnet 5 at `low` effort showed this on tau2-bench retail: once it stopped asking customers for an order ID and fetched their orders after login, a lookup turn filled the gap and cost stayed level. An early 79.8% from two runs became 74.3% when three fresh runs followed. This was the order-lookup edit, kept as cost-neutral in Anthropic's first search with the Claude API skill's `hillclimb` command on September 6, 2026.